**The working copy under `/mnt/memory/`**

The working copy is the set of memory files that the SDK worker (`EnvironmentWorker`) downloads into a self-hosted Claude Managed Agents sandbox and keeps synced. It isn't the authoritative version: the store on Anthropic's side remains the source of truth. For that reason, memory versions, redaction, and viewing or editing in the Console behave as they do for cloud sessions. When the agent reads or writes these files, the actions appear in the session's event stream as ordinary tool events.